Newly hired as a brand manager at a software company, Hannah has watched a long voice document get generated and saved. She isn't sure what to do with it next.

Tribe AI's Brand Voice plugin plans for this moment. Its guideline-generation skill, which builds brand voice guidelines from source materials, tells Claude to offer three next steps after saving:

1. Walk through the guidelines section by section.
2. Start creating content with `/brand-voice:enforce-voice`.
3. Resolve open questions.

Open questions are the ambiguities that could not be settled during generation. Each one must come with an agent recommendation, so the team can confirm or override it. Hannah might pick the walkthrough to learn the document, the command if she has a draft due, or the open questions if a high priority one blocks completion of the guidelines.